**Can the scope be skipped on a grant credential?**

Usually it can, and then the rules at the authorization server determine what the agent may do. Keycloak is the exception: with it, the scope should be set every time. Multiple scopes go into one string with spaces between them. The value sits beside the MCP server's URL in the credential that a developer adds to a vault in self-hosted Claude Managed Agents, as in `{"type": "wag", "mcp_server_url": "https://mcp.example.com/tickets", "scope": "tickets:read"}`. That structure is the `auth` object of a `wag` credential, used by workload authorization grants (beta).